Every morning Tomás opens Claude Code on his game-engine project and changes how much Claude may do without asking, because he wants file edits to go through unprompted. He would rather have each new session begin that way.

The setting for this is `permissions.defaultMode`, which chooses the permission mode that new Claude Code sessions start in. A permission mode decides which actions run without a prompt. Tomás puts this in his `settings.json`:

```json
{
  "permissions": {
    "defaultMode": "acceptEdits"
  }
}
```

The value is a string, one of `"default"`, `"acceptEdits"`, `"plan"`, `"auto"`, `"dontAsk"`, `"bypassPermissions"`, or `"manual"`. The key is unset by default, and while it is unset, the built-in default for the surface he is using applies. If he later picks `"auto"` or `"bypassPermissions"`, those two don't take effect from project or local settings and belong in `~/.claude/settings.json`.